Step 5 of the portfolio-rebalance-review skill (Claude for Financial Advisors) is the rebalance rationale memo. Every rebalance gets one for the compliance file, as a books-and-records item. Claude reads `templates/rebalance-rationale-memo.md` before writing and keeps its section headings and line labels as written. The memo must state the client objective or IPS (investment policy statement) reference, what drifted and why, what is being changed and what each change addresses, and the tax impact considered. Where the household has no tax-advantaged accounts, the memo says so.